**My model-and-effort cost search for our Claude app has hit its stopping point, but a few combinations are untested and that nags at me. Should I run them just to be sure?**

Leave them. The model×effort walk probes cells, each a pairing of a Claude model with an effort level. It is complete once no unprobed cell projects below the cost of the incumbent (your current best configuration) and the trigger for extending the walk is quiet. Probing further "to be sure" is not warranted after that.

If you want information from outside the walk, the eval-driven cost-reduction procedure has one sanctioned route: the declared quality-reference cell, a model-and-effort pairing that you designate as a reference point for quality. Spend on that cell, not on extra probes.